**`Each tunnel has its own domain`**

This message can appear in the setup log of an MCP tunnel in Claude Enterprise. Compare your configured tunnel ID and tunnel domain with the values on the tunnel's page in claude.ai, and correct whichever is wrong. If both already match the page, setup stored a wrong value, and that stored tunnel domain or ID has to be corrected.